In manufacturing, jigs, fixtures, gauges and mills turn out precise, repeatable parts that can be composed, inspected and replaced, and these are called machine tools. Datadog's Sesh Nalla wanted an equivalent for software agents: the smallest kernel required for agents to build what they need in a safe and precise manner. He calls the goal a universal machine tool for agentic systems, and Datadog's attempt at it is Temper.